**Showing a long tool input before it's complete**

*My custom tool on the Claude API takes a big block of text as its input, and users see nothing until the model has written all of it. Can I display it as it's generated?*

Use eager input streaming, documented as fine-grained tool streaming. It applies to user-defined tools, the ones you define yourself, and it lets your application show a long tool input while the model is still writing it. Users can watch the text arrive in place of an empty panel.

Two cautions come with it. The input may reach you as invalid JSON, so account for that before you run the tool. Also limit whatever you show early to actions that can be undone.